Fewer than 12 data points is the threshold below which a marketing forecast should carry a low-confidence flag. A horizon of 1-3 months is more dependable than a long-term one, and a trend-based projection can be invalidated by outside events such as a market shift, a competitor's move or an economic change. In every case the result should be shown as a range rather than an exact figure. These forecasting caveats come from the `/performance-report` skill in Anthropic's marketing plugin.